The Decide stage closes step 4 ("Keep a subagent, called as a tool") of the skill in Anthropic's single-agent-loop-kit, a starter kit for moving a multi-agent system toward one agent loop. In step 4 a subagent keeps its own context, but the main agent calls it as a tool. Decide sorts the before-and-after eval comparison into four outcomes: holds, unclear, worse, and still worse after a fix. Each outcome maps to something Claude recommends at the check-in, and the person makes the call.